**Shared mailboxes, uploads, Cowork: are labels checked there?**

No to all three. Claude's beta for blocking content by Microsoft Purview sensitivity label, announced November 18, 2026 for Enterprise plans, has these gaps. Claude for Outlook can't check labels on messages in shared and delegated mailboxes. A file that someone uploads to Claude isn't checked for labels, and neither is a file read locally in Claude Cowork. A blocked label on content reached through any of these routes won't be detected.